The brief-section-drafter skill in Anthropic's claude-for-legal repository (litigation-legal plugin) requires that every fact in a statement of facts cite the record. Acceptable cites are a page and line reference, a docket entry, or an exhibit. The skill says that writing "or conceded" is not a substitute for a record cite. Where a fact is established by a concession or stipulation, Claude is to cite the stipulation document or the hearing transcript in which the concession was made.